Reading a million tokens from the prompt cache for $0.20, compared with $8 for a million ordinary input tokens, is the list pricing of Claude Fable 5.2. Storing a prefix costs more than plain input on this model: $10 per million tokens for the 5-minute cache duration and $16 for the 1-hour duration. Output is the most expensive category, at $40 USD per million tokens.